A design engineer fears that timing a part in the CAD file will leave stray sketches behind, or that the model being timed is not the one the estimator approved.

The CAM path of the quote-build skill, part of Anthropic's Claude for Manufacturing plugin, opens with an integrity check (rule 7.5). It lists the bodies and sketches in the Fusion document. Anything not in the geometry estimate's `bodies_after` or `sketches_after` lists fails the step, and the check is repeated after the CAM step.

Next it builds one setup per row of the estimate's `setups`, with stock and stock-to-leave set explicitly (rule 7.6). Operations are created in `op_seq` order, because they cannot be reordered once made.